`compaction_incomplete_turn`, `compaction_nothing_to_summarize` and `compaction_too_many_tool_references` are reasons a compaction request to the Claude Messages API (`POST /v1/messages`) fails with HTTP status 400. `compaction_incomplete_turn` means the request ends on an `assistant` turn that is not finished. `compaction_nothing_to_summarize` means `messages` holds no `user` or `assistant` content to summarize or adopt. `compaction_too_many_tool_references` means the conversation references more distinct tools than a `compaction` block can record.